**Is Sonnet 5.6 meant for narrow, well-defined jobs, or is it just a faster 5.5?**

*Our team runs a ticket-triage agent on the Claude API. Each task has clear boundaries. A colleague says Claude Sonnet 5.6 is a drop-in swap that behaves identically out of the box. True?*

The fit is good, but the defaults aren't identical. Claude Sonnet 5.6 (model ID `claude-sonnet-5-6`) offers the best combination of speed and intelligence for well-scoped coding, agent, and enterprise workloads, and a tightly bounded triage agent falls in that group. The default effort level changed, though: Claude Sonnet 5.5 uses `high` when you don't set effort, and Claude Sonnet 5.6 uses `medium`. If you want to stay at `high` after the swap, set it explicitly.